A travel planning assistant calls the developer's own flight lookup tool, streams itineraries through an SDK, and produces weekly digests with the Message Batches API. Long itineraries sometimes stop short, and the developer wants them to continue without breaking the rest of the setup.

Resumable Messages, a beta feature of the Claude Messages API (beta header `resumption-2026-10-08`), resumes a paused turn. It has specific rules for use with the SDK, tools, message threads and the Message Batches API, collected under Resumable Messages with other features. Each part of the app should be checked against them.

Two behaviors show why. The SDK's streaming helpers move an incomplete block from `content` to `incomplete_content`, while a raw stream doesn't fill `incomplete_content`. At a `tool_use` stop, the app adds that response's `content` to the turn's `assistant` message and follows the client tools guidance, because earlier responses can have tool calls too.